**Briefing: the LIMITED DATA flag in the law-student plugin**

*What it is.* The law-student plugin in Anthropic's claude-for-legal repository tailors its study skills to materials that the student shares during setup, such as outlines, graded essays and old exams. Setup is run by the cold-start-interview skill, which writes the results into a configuration file called the practice profile. LIMITED DATA is a note in that file marking a profile built on too little material.

*When it appears.* The skill adds the note if fewer than 10 materials were shared across the interview.

*Where it goes.* A `> LIMITED DATA` note is placed at the top of the plugin config, under the written-on date. It opens with "This practice profile was written from [N] materials," where N is the count.

*What it warns about.* The note says downstream skills will operate but their outputs will be thinner, and it names three effects:

- The outline builder does not have the student's format yet.
- The exam forecast has thin signal on the student's professors.
- The IRAC grader will not know the student's writing patterns.

*What it recommends.* After gathering more outlines, graded essays or old exams, the student re-runs the interview:

```
/law-student:cold-start-interview --redo
```

*Other ways to change the configuration.* `--redo` triggers a full re-interview, but it is one of three routes. The config file can be edited directly for a quick change, and `/law-student:cold-start-interview --check-integrations` re-checks what is connected. According to the skill, the settings students most commonly adjust later are the class list, the bar jurisdiction or exam date, and the learning-style default (drill-me or explain-to-me).